**Which currency a deployment budget uses**

Only `USD` is currently supported for the spend ceiling that a Claude Managed Agents deployment stamps onto its sessions. Other ISO-4217 codes are outside the accepted set, which is closed and expands only when a new currency is priced. The Anthropic Terraform provider exposes the code, in uppercase, as the `currency` attribute of `budget.limit.max_list_cost` on items of the `anthropic_beta_deployments` data source.

```hcl
data "anthropic_beta_deployments" "all" {}

output "currency_by_deployment" {
  value = {
    for d in data.anthropic_beta_deployments.all.items :
    d.id => d.budget.limit.max_list_cost.currency if d.budget != null
  }
}
```